**Matching your selected use case to your work after a flag**

A selected use case that doesn't fit the work at hand is worth ruling out when Claude pauses or switches models in Claude Science because a message was flagged. Look at which use case is selected, and switch to the one that fits; support.claude.com/en/articles/16975617 has the steps. This advice is only for people whose admin has assigned them multiple use cases, in an organization that belongs to the Life Sciences Verification Program, which is in beta.